Rafael runs an internal LLM gateway for his team. Streaming through it mostly works, but whenever a stream fails, Claude Code's second attempt comes back garbled and the turn ends with `API returned an empty or malformed response`. His direct tests show that only the gateway's non-streaming route is broken.

That second attempt is Claude Code's non-streaming fallback: it retries a failed streaming request without streaming. When only the non-streaming route through a gateway is at fault, Rafael can turn the fallback off with an environment variable:

```bash
export CLAUDE_CODE_DISABLE_NONSTREAMING_FALLBACK=1
```

One exception remains. If the streaming endpoint itself returns `404`, Claude Code still falls back to a non-streaming request, even with the variable set. In that case a request can still land on the gateway's broken route.